A newly hired head of procurement sees an unfamiliar vendor among the plugins in the Claude marketplace and wonders whether it covers purchasing or only receipts, and how it sits with the company's main business system. Payhawk describes itself there as an AI-native spend management platform that orchestrates global money across Cards, Expenses, Travel, Accounts Payable and Procurement. In Payhawk's account, it provides a global money account on top of a company's ERP (enterprise resource planning system), combined with agents that enforce rules, policies and budgets on every payment. Purchasing is therefore one of the five areas named, and Payhawk positions the platform as a layer on top of the ERP.